A research-lab tool needs a sidebar for browsing the notes its agent has saved, one project at a time. The prototype fetches every note and sorts them by location in the browser, though the sidebar only ever shows a single project.

Those notes are memories: text documents, each at a `path`, inside a memory store in Claude Managed Agents (beta). ListMemories can do the narrowing on the server:

```
GET /v1/memory_stores/{memory_store_id}/memories
anthropic-beta: agent-memory-2026-07-22
```

The endpoint accepts two filters, `path_prefix` and `depth`. If each project's notes share a leading path, the sidebar passes it as `path_prefix`, and it can filter further with `depth`.

The response items come in two kinds, `Memory` and `MemoryPrefix`. The rendering code has to handle both and cannot assume that every item is a document.